To tell whether a new weekly schedule took effect, look for evenly spaced fire times in the create response of the Claude Managed Agents scheduled deployment (beta). With cron expression `"0 20 * * 5"` and timezone `America/New_York`, the example lists `"2026-05-09T00:00:00Z"`, `"2026-05-16T00:00:00Z"` and `"2026-05-23T00:00:00Z"` under `upcoming_runs_at`. That deployment object also carries `"status": "active"`, `"paused_reason": null`, `"last_run_at": null` and `"id": "depl_01xyz"`.